**Q: Does `detect-breaking-changes` ever compare against something other than `main` or the `breaking-change-baseline` tag?**

Yes, the anthropic-sdk-rust CLAUDE.md describes two more cases. The CI job, where it runs, checks the generated tests from a base against your branch, normally the `breaking-change-baseline` tag or else `main`. First, where the repository also keeps a separate branch for the next release, a branch with commits of its own uses the commit where it left that release branch as its base, so a break that is already there doesn't fail it. Second, if one of the branch's own commits has a `breaking-change-baseline-<name>` tag, that tagged commit is the base.